**Who writes what in Claude Managed Agents: skills, prompt line and workflow**

Sorting the pieces of an agent by author makes it clear where to look when something needs to change. Three pieces are easy to mix up. Dynamic workflows, which appear below, are the feature by which an agent runs many agents in phases as a background workflow run.

| Piece | Author | Where it lives | Developer's job |
|---|---|---|---|
| Repository skills | The team | `.claude/skills` at the root of a GitHub repository | Keep them in that directory |
| Workflow setup | The developer | The agent's `multiagent` setting and system prompt | Supply both parts |
| The workflow of a run | The agent | Readable by the developer | Read it before tuning |

**Repository skills.** A team that prefers its skills to come from the codebase can skip uploading them. The session discovers the contents of the root `.claude/skills` directory as it starts, so both the location and the timing are fixed: repository root, session start.

**Workflow setup.** The developer contributes two things. One is `workflows: {type: "enabled"}` inside `multiagent`. The other is a sentence in the system prompt stating when the agent should begin a run. A config with only the setting has completed half of the setup.

**The workflow itself.** This piece reverses the direction. The developer does not draft it, since the agent writes it for the run. When a run costs too much, takes too long or returns weak results, the developer opens that workflow and reads it first, and only afterwards decides what to alter.

As an example, a developer who is disappointed by a run's output might be tempted to edit a skill or the prompt line straight away. The order to follow is to read the agent's workflow, then choose an edit.